**Our platform team can't touch the shared Entra registration, and it emits v1.0 tokens. Is Claude API federation a totally different setup for us?**

No. Workload Identity Federation, which exchanges a Microsoft Entra token for an Anthropic access token, needs four adjustments for v1.0:

1. The issuer URL is `https://sts.windows.net/<TENANT_ID>/` in place of `https://login.microsoftonline.com/<TENANT_ID>/v2.0`.
2. In the Claude Console's **Connect workload** wizard, the **Token issuer** selection is **v1 (sts.windows.net)**.
3. The token's `aud` holds the identifier URI you passed as `resource`, such as `api://<APP_ID>`, so the federation rule's `audience` takes that exact value.
4. The caller's client ID arrives in `appid`, not `azp`.

Everything else carries over, because `oid`, `sub` and `tid` have identical values in both token versions.